**`allowed_hosts` and `allow_mcp_servers` in a `limited` environment**

With a `limited` environment in Claude Managed Agents (beta), `allowed_hosts` is checked against the hosts of declared MCP servers. Session creation fails with a 400 error when the agent, or any agent listed in `predefined_agents` under `subagents` or `workflows`, declares a server whose host is missing from it. `allow_mcp_servers`, set to `true` in the environment's networking, turns the check off. The two `predefined_agents` lists belong to the `multiagent_20261001` type, which Amazon Bedrock doesn't offer.